**Q: I run Claude Code with telemetry disabled and use Claude in Chrome. The Chrome extension used to ask me about browser actions itself. Why is Claude Code handling that now?**

That came with Claude Code 2.1.251, released August 28, 2026. It changed Claude in Chrome so that browser actions always went through Claude Code's permission checks. Sessions with telemetry disabled were included: before that version, they had used the Chrome extension's own prompts. After the change, browser actions passed through Claude Code's checks whether telemetry was enabled or disabled.